Prompt audits and requests for shorter answers are two Claude Platform levers with similar savings. An audit reviews prompts against the model now being run. It saved 14% on both model upgrades that Anthropic tested, lost no quality, gained some on one of them, and sped up runs by reducing tool rounds. Asking for shorter answers saved about 13%, the result of 39% fewer output tokens, again with faster responses and no quality cost.